Suppose a project repository holds other git repositories inside it, and you want Claude Code to work in an existing worktree of one of the inner ones. On the session's first move into a worktree, Claude can do that, just as it can enter a worktree of the outer, current repository. A self-hosted environment running v2.1.352 or later is able to refuse the nested repository, however. The mechanism is the `EnterWorktree` tool, called with a `path` that points at the worktree.